**Who syncs memory stores**

Memory store syncing is handled by your workers when you run a self-hosted Claude Managed Agents server. Get those workers ready in the same way as you would for memory stores in self-hosted sandboxes. Remember, too, that the server starts empty: memory stores from the hosted service can't be imported, so create them again and update the IDs in your client.